An events coordinator at a training company has asked a contractor to connect their tool to the firm's Zoom meetings and webinars. The contractor needs to tell her which two values to copy from the company's Zoom app, and where they live.

The RTMS environment-variable reference in the partner-built Zoom plugin for Claude (repository anthropics/knowledge-work-plugins) names them. In OAuth mode, a Zoom RTMS deployment requires `ZOOM_CLIENT_ID` and `ZOOM_CLIENT_SECRET`. According to the reference, both are used for RTMS subscription and authentication in Meetings/Webinars mode, which is the case the contractor is building for.

The coordinator finds both in Zoom Marketplace, under the OAuth app credentials. The contractor then sets them in the `.env` file:

```
ZOOM_CLIENT_ID=your_client_id
ZOOM_CLIENT_SECRET=your_client_secret
```